# Questions and Answers: From Demand Letter to `triage.md`

These answers concern `/demand-received`, the skill for triaging inbound demand letters in the litigation-legal plugin of Anthropic's claude-for-legal repository.

**What does the skill take from the letter itself?**
Its opening step lists the fields for Claude to extract. On the parties, these are the sender (entity, signer, and counsel if an outside firm signed) and the recipient entity or person at the company. On timing, they are the delivery method and the date received versus the date signed. On substance, they are the demand type, the specific asks and when they are due, the sender's version of the facts, the statutes, contract provisions and theories cited, and the threatened consequences of not complying. The last field is settlement-communication framing.

**Does Claude confirm that the law cited in the letter is correct?**
It is told not to. During the merit assessment, the instruction reads: "Flag cites for user verification — do not attempt to validate law autonomously." The cited provisions and statutes are marked for the user to check.

**How is the verdict on merit expressed?**
The demand receives one of four ratings: substantial merit, debatable, weak, or frivolous. Bluntness is requested, on the ground that the user is triaging the letter and is not yet writing a brief.

**Where are the results saved?**
The triage and the letter share a folder named for the demand's slug, its short identifier:

```
~/.claude/plugins/config/claude-for-legal/litigation-legal/inbound/[slug]/triage.md
~/.claude/plugins/config/claude-for-legal/litigation-legal/inbound/[slug]/incoming.[ext]
```

Claude writes the first file. The second is either a copy of the incoming letter or a link to it.